# Worked example: one `server/discover` exchange in MCP

This walkthrough follows a client and a server speaking Model Context Protocol (MCP) version 2026-07-28.

**The client asks.** ExampleClient sends a `DiscoverRequest`, a JSON-RPC message made of `jsonrpc`, `id`, `method` and `params` (type `RequestParams`):

```json
{
  "jsonrpc": "2.0",
  "id": "discover-1",
  "method": "server/discover",
  "params": {
    "_meta": {
      "io.modelcontextprotocol/protocolVersion": "2026-07-28",
      "io.modelcontextprotocol/clientInfo": { "name": "ExampleClient", "version": "1.0.0" },
      "io.modelcontextprotocol/clientCapabilities": {}
    }
  }
}
```

**The server succeeds.** Its reply is a `DiscoverResultResponse`, which carries `jsonrpc: "2.0"`, an `id`, and a `DiscoverResult` in `result`:

```json
{
  "jsonrpc": "2.0",
  "id": "discover-1",
  "result": {
    "resultType": "complete",
    "supportedVersions": ["2026-07-28"],
    "capabilities": { "tools": {}, "resources": {} },
    "_meta": {
      "io.modelcontextprotocol/serverInfo": { "name": "ExampleServer", "version": "1.0.0" }
    },
    "instructions": "This server provides weather and resource utilities. Prefer `get_weather` for forecast lookups.",
    "ttlMs": 3600000,
    "cacheScope": "public"
  }
}
```

**Reading the identity.** The server's name and version sit in `_meta` under the key `io.modelcontextprotocol/serverInfo`. Here they are `ExampleServer` and `1.0.0`. The `capabilities` object lists `tools` and `resources`.

**Selecting a version.** `supportedVersions` enumerates the MCP protocol versions this server supports, and the client should take its version for later requests from that list. The list has a single entry, so ExampleClient continues with `2026-07-28`.

**Deciding when to ask again.** `ttlMs` is the server's hint, in milliseconds, for how long the client MAY cache this response before re-fetching. Its semantics are analogous to max-age in HTTP Cache-Control. The value `3600000` amounts to one hour, so a discovery result received at 09:00 counts as fresh until 10:00.